Noor uses Code Mode in Claude Code, where Claude writes scripts that make tool calls. She found it a little sluggish, could not see what a script was doing mid-run, and once had a script halt over an edit that left a file unchanged.

Claude Code 2.1.328 addressed each complaint. In auto and bypass-permissions modes, a 0.75 second pause that followed most scripts was removed, so Code Mode runs faster there. While a script is running, Code Mode displays the command in progress along with its output. An edit that changes nothing no longer brings a script to a stop.

The release also trimmed Code Mode's tool descriptions, which lowers the number of tokens it uses.